**Telling Claude how a pause turned out**

A public library's assistant searches partner catalogues for interlibrary loans, a slow job. After each pause the developer sends a bare "ok", which says nothing about whether the search finished, is still going, or never started.

Anthropic's Python tutorial for async tools on the Claude Messages API picks one answer per response and gives it to every `wait` call in that response:

```python
if late_results:
    wait_answer = "A result arrived."
elif running:
    wait_answer = f"No news. The wait ended after {held_seconds} seconds."
else:
    wait_answer = "No call is running."
```

`late_results` holds final results just collected from background calls, and `running` tracks unfinished ones. Collected results take priority, even if another search is still going. `held_seconds` is `int(time.monotonic() - hold_start)`, the whole number of seconds that the hold lasted. Each answer is sent as a `tool_result` carrying the wait call's id in `tool_use_id`.